The spreadsheet that a paint manufacturer's developer uses to track Claude add-ons has one row per name. Two different add-ons called `color-match` keep overwriting each other's row.

Claude Enterprise plugin names are unique within a marketplace, which is a container of plugins, so a name alone is a poor key. Each marketplace has an owner: the organization owns its marketplaces, and each member can have personal ones. It also has a source. `manual` means plugins are uploaded, either in claude.ai or, for an organization marketplace, through the Plugins API. The other sources synchronize from Git.

Recording `marketplace_id` beside the name separates the rows. This Python SDK call lists organization-owned plugins and works with an Enterprise Admin API key that has `read:plugins`:

```python
client = anthropic.Anthropic()

plugins = client.organization.plugins.list(owner_type="organization", limit=20)

for plugin in plugins:
    print(f"{plugin.marketplace_id}: {plugin.name}")
```